**Q: The final run in the Claude Cookbooks latency notebook has 36 settings, yet only 32 get ranked. What happened to the rest?**

The four missing settings are those of Haiku 5.5 at `low` effort. The Claude Cookbooks latency optimization notebook has a 95% bar, and Haiku 5.5 at `low` fell short of that bar on the baseline loop, so the notebook leaves it out of the final ranking.

The data file for that run, `race.jsonl`, covers 9 shortlisted model settings, each with prefetch and bigger pages on or off, for 36 settings in total. With Haiku 5.5 at `low` set aside, the notebook ranks the other 32. The omission happens in the notebook; in the file, all 16,632 attempts that were run count.